Claude Opus 4.5 was run with extended thinking in the August 2026 results of Anthropic's initial browser prompt injection evaluation, because it does not support the newer default of adaptive thinking. Claude Sonnet 5, Opus 5 and Fable 5 were run with adaptive thinking at medium effort. Anthropic's November 2025 results had been produced without extended thinking enabled, but thinking cannot be disabled for Fable 5, so the results published with the Claude in Chrome general availability announcement had thinking enabled.